**Q: Our retro board in Miro is a mess of notes. Can Claude tell me what we decided, and can it look through my other boards too?**

Claude can do both through the Miro connector, which is listed on the claude.com marketplace. For a single board, drop the Miro board URL into Claude, and it can pull out the themes, the decisions and the open questions. The listing names retros (retrospective meetings), planning sessions and strategy maps as the kinds of boards this summarizing applies to. For wider lookups, the connector lets you search across boards, and that search covers every board you have access to. The listing calls this use case "Summarize and search boards".